Every time someone logs in to an application with a Claude account, the application takes part in an authorization code flow that includes Proof Key for Code Exchange (PKCE). The flow follows OpenID Connect (OIDC), with Anthropic in the role of OpenID provider. The system that carries these logins for the beta feature called signing in with Claude is Claude Platform OAuth.